Mei leads a small team at an online furniture retailer and is estimating sprint work. One ticket reads "rename the Anthropic SDK dependency, ten minutes." She suspects that a product rename might carry behavior changes, and she wants to know before committing to that estimate.

Her suspicion is right. Claude Agent SDK v0.1.0 introduced breaking changes for users migrating from the Claude Code SDK, its former name. The aim was to improve isolation and explicit configuration. Two of them call for code edits. In Python, the type `ClaudeCodeOptions` became `ClaudeAgentOptions`. In both TypeScript and Python, the SDK uses a minimal system prompt by default, so code that relied on Claude Code's system prompt has to request the `claude_code` preset explicitly. A third default, for loading filesystem settings, was briefly changed in v0.1.0 and then reverted, so it needs no migration action.